# Migration guide: retrofitting cache diagnostics into a running chat service

An existing Python chat handler on the Claude API needs a few edits to report why its prompt cache misses. Cache diagnostics is stable, supports `claude-opus-5-6`, and works by comparing each request with a stored fingerprint (hashes and token-count estimates) of the previous one.

**1. Store the last response ID.** Keep `prev_id` beside `messages`, starting at `None`.

**2. Give every turn the same four steps:** append the user message, call the API, report any reason, then save the reply and ID.

```python
import anthropic

client = anthropic.Anthropic()
SYSTEM = "You are a cooking assistant."

def run_turn(messages, prev_id, text):
    messages.append({"role": "user", "content": text})
    response = client.beta.messages.create(
        model="claude-opus-5-6",
        max_tokens=1024,
        cache_control={"type": "ephemeral"},
        system=SYSTEM,
        messages=messages,
        diagnostics={"previous_message_id": prev_id},
    )
    if (
        response.diagnostics is not None
        and response.diagnostics.cache_miss_reason is not None
    ):
        print(response.diagnostics.cache_miss_reason.type)
    messages.append({"role": "assistant", "content": response.content})
    return response.id

messages, prev_id = [], None
prev_id = run_turn(messages, prev_id, "Suggest a soup.")
prev_id = run_turn(messages, prev_id, "Make it vegetarian.")
```

The opening call sends a null ID to opt in and receives `diagnostics: null`, having nothing to compare. Later calls send the most recent `id`.

**3. Expect `previous_message_not_found` during rollout.** An ID saved from a request that lacked the `diagnostics` object has no fingerprint. The same type typically follows a prior request from another workspace or a long pause between turns. It is not evidence of a changed request. Send the object on every turn and compare turns that are close in time.

**4. Plan for more than one round of fixes.** Only the earliest divergence is reported, so correct that one and run again to see what it was hiding.